A trainer is writing a one-page reference card for new advisors who will use Claude alongside their client data. She has covered contacts and meetings, and now needs the exact names of the remaining tools, the ones concerned with AI-produced results.

The Zocks listing in the Claude marketplace shows three tools with the `ai_results` prefix:

```
ai_results_list_results
ai_results_get_ai_result
ai_results_get_agent_result
```

One name is a listing operation, `ai_results_list_results`, and two are retrieval operations, `ai_results_get_ai_result` and `ai_results_get_agent_result`. The last two are easy to mix up on a card, since they differ only in `ai` versus `agent`. The Zocks listing gives the names without explaining how an AI result differs from an agent result, so her card records the names exactly as written. Together with two contact tools and three meeting tools, they make up the eight Zocks tools.